**Extracting the self-hosted Claude Managed Agents release archive**

The release archive of self-hosted Claude Managed Agents is unpacked with `tar`, and the Docker Compose steps run from its `compose` directory. Replace `<archive>` with the archive's name, without `.tar.gz`:

```bash
tar -xzf <archive>.tar.gz && cd <archive>/compose
```

The umask matters here. If it is stricter than `022`, the binaries lose their execute permission for other users, and the server container can't start them. Set the umask to `022` and extract the archive again.